More tokens for "thinking" did not produce better security assessments in one company's tests; the larger allowance made the model overly cautious and too conservative about security issues. The model was Claude, and the company was Semgrep, a cybersecurity vendor that uses such findings to fine-tune Claude's parameters for security tasks. Anthropic's case study describes the discovery as counterintuitive. It mentions Claude 3.7 Sonnet by name but does not tie this finding to a particular version.